Suppose a connection fails midway through a streamed Claude response, and `message_stop` never arrives. If the request was a continue request on a message thread (beta, header `message-threads-2026-08-12`), meaning it sent only new messages and a `previous_message_id`, recovery takes up to two steps. Resend the identical continue request first. Then check for an error: replay the whole conversation from your own copy in a new create request if the Messages API answers with the code `thread_already_continued` or `thread_continue_in_flight`.